**Ninety days and five years: where a tunnel's certificate lifetimes come from**

Inspecting an MCP tunnel on Claude Platform (research preview) may show a server certificate that is valid for 90 days, with an RSA 4096-bit key and a wildcard Subject Alternative Name, under an ECDSA P-256 certificate authority that is valid for 5 years. Certificates made this way are compliant as generated, so checking them against the requirements is a task only for teams issuing from their own PKI. These values are the output of the MCP tunnels setup component.